**Q: I came across something called break-trace in Anthropic's finance repo. What is it for?**

It is a skill in the GL Reconciler agent plugin, part of Claude for Financial Services, the GitHub repository anthropics/financial-services. The file lives at `plugins/agent-plugins/gl-reconciler/skills/break-trace/SKILL.md`.

Its job is to find the root cause of a reconciliation break, meaning a row where the general ledger (GL) and the subledger disagree. Starting from that break row, Claude follows the audit trail back to the originating entry on each side, the GL posting and the subledger transaction, and then states what differs between them and why. Like the repository's other outputs, the result is draft analyst work for a qualified professional to review.